**Q: I'm a developer. For refactoring and running tests in my repo, Claude Code is the one to pick over Cowork, yes?**

Yes, that matches Anthropic's guidance. The Claude product matrix in the Claude Cowork product guide, a table of when to use what, says Claude Code is best for agentic coding inside a repo, and it names building, refactoring and testing as the kinds of work involved. Developers are its primary users, and it runs in the terminal and the IDE. The matrix's example task for Claude Code is nearly the job you describe: "Refactor this module and run the tests."